**How to tidy up custom widgets around a plan change in Claude for iOS**

Custom Home Screen widgets, which Claude makes in a chat, are in beta on the Pro, Max, and Ultra plans. On a plan without them, a widget shows "This widget isn't available for this account" the next time you open the Claude app. Its scheduled task needs separate attention.

1. **Work out which widgets have a task.** Claude sets up a scheduled task for content such as a morning digest. Each run counts against your usage limits, and once those are used up, runs spend usage credits if you have credits turned on.

2. **Find out whether the new plan has scheduled tasks.** If it has none, the widget's task is saved but doesn't run. If the plan does include them, delete the task under Scheduled.

3. **Delete widgets you no longer want.** Open the widget in Artifacts, tap the "···" menu, and tap "Delete." An alert that names a scheduled task means the task and its past runs go too, and the chats from those runs can be deleted with them.

4. **Stop credit spending.** After deleting a widget, check Scheduled for its task, since a task in a project or one you made yourself isn't stopped by the deletion. The other option is to switch off usage credits in Settings > Usage.